# Decision guide: 1M context on Opus 4.6 or Sonnet 4.6, by plan

In Claude Code, Opus 4.6 and Sonnet 4.6 get a 1 million token context window only through a `[1m]` model variant. Find your plan below to see what each variant requires when Claude Code connects to the Anthropic API directly.

**Max or Ultra.** Opus 4.6 with 1M context comes with the subscription. Sonnet 4.6 with 1M context does not, and it needs usage credits. To stay within the subscription on a 4.6 model, choose Opus 4.6.

**Team or Enterprise.** The same rule applies: Opus 4.6 at 1M is included and Sonnet 4.6 at 1M needs usage credits. On Team, the Opus 4.6 inclusion covers both Team Standard and Team Premium seats.

**Pro.** Neither variant is included. Opus 4.6 and Sonnet 4.6 each require usage credits for 1M context.

**API or pay-as-you-go.** Both variants are fully accessible.

No subscription plan includes Sonnet 4.6 at 1M. If you want it on Pro, Max, or Ultra, launch the session with the variant named on the command line:

```bash
claude --model 'claude-sonnet-4-6[1m]'
```

**Where the tokens are charged.** An included variant, such as Opus 4.6 at 1M on Max, remains covered by your subscription. A variant that requires usage credits, such as Sonnet 4.6 at 1M on Max or either model on Pro, has its tokens billed to usage credits.